Tomasz manages training time for a platform engineering group. One of his engineers asks to spend part of an afternoon on a recorded conference session, and Tomasz wants to know what she should have in hand at the end: a set of notes, or something the team can use.

The session in question is "AI with Claude on AWS: From Code to Orchestration" from Code with Claude, and its description states the intended result directly: "You'll leave with a working, team-tuned agentic dev environment on Bedrock." That is the description's own claim about the 45-minute session, and "Bedrock" here means Amazon Bedrock.

The description also lists how participants were to get there. They set up Claude Code in Amazon Bedrock, use CLAUDE.md to teach it the team's conventions, and convert everyday workflows into reusable agent skills. Tomasz can measure the afternoon against that stated aim.